**How to control your own camera, microphone and speaker in the Zoom Video SDK for Web**

These steps follow the Video SDK for Web architecture guide in the partner-built Zoom plugin, which is published in Anthropic's knowledge-work-plugins repository. They cover the local user's media.

**1. Get the stream at the right moment.** Every control below is a method on the media stream, and the stream comes from the client, a singleton that is the entry point to the SDK. Wait until `join()` has completed before calling `getMediaStream()`. The stream does not exist earlier, so the call must never come first.

```javascript
await client.join(topic, signature, userName, password);
const stream = client.getMediaStream();
```

**2. Turn the camera on or off.** Use `startVideo()` to start the user's own camera and `stopVideo()` to stop it. To move to a different camera, pass its device ID to `switchCamera()`.

```javascript
await stream.startVideo();
await stream.switchCamera(deviceId);
await stream.stopVideo();
```

**3. Manage audio.** Two pairs of methods apply. One pair starts and stops audio, and the other mutes and unmutes it. Each is called with `await`.

```javascript
await stream.startAudio();
await stream.muteAudio();
await stream.unmuteAudio();
await stream.stopAudio();
```

**4. Change audio devices.** The microphone and the speaker have separate methods, each taking the ID of the device to use. Call `switchMicrophone()` for the microphone and `switchSpeaker()` for the speaker.

```javascript
await stream.switchMicrophone(micId);
await stream.switchSpeaker(speakerId);
```